**Serve the new certificate** is a step in replacing the certificate authority (CA) that setup created for a Claude Enterprise MCP tunnel. On Helm, it checks that the stored CA signed the stored server certificate, and restarts the deployment only if the check passes. The first command overwrites any `ca.crt` in the current directory. For an install with another name, substitute it for `mcp-tunnel`.

```bash
kubectl -n mcp-tunnel get secret mcp-tunnel -o jsonpath='{.data.ca\.crt}' | base64 -d > ca.crt
kubectl -n mcp-tunnel get secret mcp-tunnel -o jsonpath='{.data.tls\.crt}' | base64 -d |
  openssl verify -no-CApath -no-CAstore -CAfile ca.crt &&
  kubectl -n mcp-tunnel rollout restart deployment/mcp-tunnel &&
  kubectl -n mcp-tunnel rollout status deployment/mcp-tunnel
```